A postdoctoral researcher is planning a project that runs through several stages. She expects to predict molecular structures, run docking, look at genomic data, fine-tune and run a model, simulate, and finally check that her workflow holds together. She wonders whether one Claude plugin touches all of these areas or whether she will be hunting for a separate one at each step.

The NVIDIA BioNeMo Agent Toolkit, made by NVIDIA BioNeMo and listed in the Claude plugin marketplace, names six areas that its 40 skills cover: structure prediction, docking, genomics, model fine-tuning and inference, simulation, and workflow validation. Laying her plan beside that list, she finds each stage matched to a named area, from structure prediction at the start to workflow validation at the end.